For each new AI app at his publishing company, Dmitri writes fresh glue code to reach the same catalogue system. A colleague told him an open standard exists for this kind of connection, and he wants to learn both the server side and the client side.

The standard is the Model Context Protocol (MCP), and the Claude Academy course "Building with the Claude API" has a "Model Context Protocol" module. It starts with "Introducing MCP", "MCP clients" and "Project setup". Next come "Defining tools with MCP", "The server inspector" and "Implementing a client". Resources get two lessons, "Defining resources" and "Accessing resources", and prompts get two as well, "Defining prompts" and "Prompts in the client".

Dmitri can follow the ten lessons in that order and check himself with "Quiz on Model Context Protocol".